**Q: I budgeted roughly one output token per single-letter answer on `claude-opus-5-6`. Why is my estimate so far under, and can I bring usage down?**

Your estimate leaves out thinking, which `claude-opus-5-6` has on by default and which is billed as output. It's easy to overlook, because a Messages API request that doesn't ask for a thinking summary gets an empty `thinking` field:

```json
{
  "type": "thinking",
  "thinking": "",
  "signature": "EosnCkYICxIMMb3LzNrMu..."
}
```

An empty string doesn't mean that the thinking was free. In one example on this model, a response with that block and the answer `C` reported 31 `output_tokens` in `usage`. To spend fewer tokens, set a lower effort level.